**Adding a new asset or a new revision through Claude**

Creating an asset and revising one are separate jobs, and the Claude marketplace has a plugin that lists tools for each. For creation there are `frontify_create_asset` and `frontify_create_asset_from_url`. For revisions there are `frontify_add_asset_revision` and `frontify_add_asset_revision_from_url`. All four begin with the prefix `frontify_` and belong to the Frontify plugin, which gives Claude users access to brand guidelines, assets and creative templates stored in Frontify.